Route A is the starting setup in the guide to Binder Gauntlet, Anthropic's skill for miniprotein binder design. It runs Claude Code with the `binder-gauntlet` skill on a GPU machine the user controls, which can be a workstation, a cloud instance in the user's own tenant, or an interactive session on a cluster node. The guide's authors developed and tested the method on this setup and recommend it for the first run. Their advice is to begin with one session, one GPU and a fixed time budget.